**Q: I work on agents myself. What capabilities did Factory say its coding agents needed from a model?**

Factory CTO and Co-Founder Eno Reyes gave a list in Anthropic's case study on Factory, which builds Claude-powered software engineering agents called Droids. He framed the goal as "We're trying to model human cognition" and said the systems must be agentic in nature. By his account they need planning, subgoal decomposition, reflection on failure, and refinement of tasks as they act. They also need both short-term and long-term memory, along with the ability to retrieve information and use tools. His verdict on the model provider: "Anthropic and Claude have consistently delivered what we need to get there." Factory was using the Claude 3 model family in that case study.